To go from "a message was viewed" to "this conversation in this application was viewed," an organization needs its own metadata stored beside each message ID. An Access Transparency `anthropic_access` event identifies the content an Anthropic reviewer saw by a `msg_...` value in `resource_details.id`. The organization's logs supply the rest, such as application, end user, or conversation. The value to record next to that metadata at request time is the `id` field of the Claude Messages API response.